After reading through a vendor's plugin catalog line by line, an IT administrator named Leila wants her staff's Claude Code installations to stay on exactly the version she looked at, even when the vendor pushes new commits.

For a marketplace fetched through a `github` or `git` source, she sets `ref` to the full SHA of the reviewed commit. Refreshes and auto-updates then can't move the marketplace off that commit.

```json
{ "source": "github", "repo": "acme-corp/plugins", "ref": "a1b2c3d4e5f6a7b8c9d0e1f2a3b4c5d6e7f8a9b0" }
```

Order matters in the rollout. Leila should update Claude Code on every machine before she distributes this source, because versions earlier than v2.1.324 can't load a marketplace pinned to a SHA. The pin is refused for marketplaces with reserved names, and it doesn't cover plugin entries that have their own remote sources, which need separate pins.